**Q: Channel names and team names: how does the plugin customizer look them up?**

Anthropic's cowork-plugin-customizer skill, part of the cowork-plugin-management plugin in the knowledge-work-plugins repository, covers this in its `search-strategies.md` reference. To find an organization's channel and team names, the reference suggests the search "standup" OR "engineering" OR "releases". It also suggests looking for channel naming patterns.

Channel/team names is one of three categories that the file lists under "Finding Organization Values". The other two are workspace/project IDs and team conventions, and all three help gather organizational context during plugin customization.